**With Gift Finder by Supraise, I assume each gift is a one-off and I pay inside Claude. Right?**

No on both counts. According to its listing in the Claude marketplace, the Gift Finder by Supraise plugin offers two ways to give: you can send a gift once, or you can set up a recurring surprise, meaning gifting that repeats instead of happening a single time. As for payment, the listing says, "You review and pay on Supraise." The sequence is that you describe the recipient and your budget, the plugin returns real products from major retailers, and you choose between a single send and a recurring surprise. The review and the payment both take place on Supraise.